**The marketplace is there, but the plugin isn't**

Hana, a research software engineer, wants help measuring whether her Claude Code skill (a `SKILL.md` instruction file) improves her analysis scripts. She tries to install the skill-creator plugin, which automates that comparison, and Claude Code reports a message of this form:

```text
Plugin "<name>" not found in marketplace "claude-plugins-official"
```

She checks her spelling twice and finds no typo. A likely cause is that her local copy of the marketplace catalog, the list of plugins Claude Code looks through, is out of date. At the Claude Code prompt she refreshes it and retries:

```text
/plugin marketplace update claude-plugins-official
/plugin install skill-creator@claude-plugins-official
```

A stale catalog is a possible cause, not a certain one, so the retry can print the same message again. If the error had instead been `Marketplace "claude-plugins-official" not found`, the fix would be `/plugin marketplace add anthropics/claude-plugins-official`.